The token delivery channel in Linked billing (Claude Platform OAuth, beta) is the path that carries each refreshed customer access token from your back end into an agent's sandbox, and you build it yourself. At the sandbox end, your code receives the token while running as the agent's user. It then writes the token to a file inside a `credentials` directory, where the agent's client can read it for Claude API calls that bill only that customer.